Build Notification and Error Notification are two sample Zoom Team Chat cards in the Zoom plugin's message card reference, in Anthropic's knowledge-work-plugins repository. Both follow one pattern: a `head` title, a `section` holding a status message beside a colored sidebar, a `fields` block of details, and an `actions` row of buttons such as View Logs. The build card's sidebar is green (`#10b981`), and the error card, shown here, uses red (`#ef4444`).

```javascript
{
  "content": {
    "head": { "text": "⚠️ Service Alert" },
    "body": [
      {
        "type": "section",
        "sidebar_color": "#ef4444",
        "sections": [
          { "type": "message", "text": "Database connection failed" }
        ]
      },
      {
        "type": "fields",
        "items": [
          { "key": "Service", "value": "api-prod" },
          { "key": "Error", "value": "Connection timeout" },
          { "key": "Time", "value": "2026-02-09 18:30:00 UTC" }
        ]
      },
      {
        "type": "actions",
        "items": [
          { "text": "View Logs", "value": "logs", "style": "Primary" },
          { "text": "Acknowledge", "value": "ack", "style": "Default" }
        ]
      }
    ]
  }
}
```